**Meeting a latency requirement without losing needed performance**

An application that must respond quickly still needs output good enough for its job, so speed alone does not settle which Claude model to use. The approach given in the evaluation of the Claude Cookbook guide to retrieval augmented generation (RAG), dated July 2, 2024, was to assess candidate models against the particular use case and keep the one that satisfies both demands. The decision is a matter of model choice, weighing latency against capabilities.